Claude Code sessions in the terminal receive the skills and plugins that a user has enabled on their claude.ai account. The condition is that the Claude Code session must be signed in with the same account on which those skills and plugins were enabled. Anthropic announced this sync in the claude.com changelog entry titled "Your claude.ai skills and plugins come with you to Claude Code." The feature applies to the CLI, meaning Claude Code's command-line interface.